**If I switch on "Only allowed accounts can be linked" for GitHub in our Claude organization, will existing links that I haven't approved get cut off right away?**

They won't. An account that's already linked keeps working until you unlink it, allowed or not.

The setting, on the Git providers page for Team and Enterprise plans, restricts which github.com organizations and personal accounts can be linked to your Claude organization. It's off by default. Once on, it binds Owners as well as members: with `example-corp` as the only allowed account, nobody in either role can link a member's personal account. To remove older links you don't approve, unlink them yourself.